**Working with one specific skill version**

When the target is a single version of a skill on Claude Platform, the Skills API (no longer in beta) addresses it at `/v1/skills/{skill_id}/versions/{version}`. Reading that version is a `GET` on the path, and removing it is a `DELETE`. The read is named GetVersion and the removal DeleteVersion. Deleting the skill itself is a different call, `DELETE /v1/skills/{skill_id}`, or DeleteSkill.